A tool call frame's verdict applies to every call the frame lists. In Inference hooks, available only to Claude Enterprise organizations, Anthropic sends this frame when Claude produces tool calls, and the AI security server answers allow or deny for the whole group, with no way to split the decision by call. Code running in the code execution tool can also call tools; Anthropic submits those calls in separate tool call frames before they run.